Creating documents and organizing everything into folders from Claude are two uses described for one Claude Marketplace plugin. Its tool list has `documents_list`, `documents_create`, `documents_move` and `documents_delete` for documents, and `folders_list` is the only tool it names for folders. These five are part of the 24 tools listed for the Craft plugin.